**Briefing: The Five Required Elements of a Differentiated Science Lesson**

Rule R5 in the science reference of Anthropic's `k12-lesson-differentiation` skill (repository anthropics/k12-teacher-skills) requires five pieces of pedagogical infrastructure in every differentiated science lesson. All five are embedded inline in the lesson plan. The lesson serves three tiers of students: below, at and above level.

**Formative check.** This is a concrete prompt given mid-lesson or at the end, such as an exit ticket or a CER (claim, evidence, reasoning) check. "Circulate and observe" does not qualify. It sits inline in the phase where it happens.

**Anchor activity.** Early finishers get a standard-aligned extension that must require the lesson's foregrounded SEP (science and engineering practice), so busywork is excluded. It is written in student-facing language in `shared.anchor_activity` and appears at the end of the lesson plan and on all three worksheets. If it exists only as a description in the plan, that is a failure.

**Flexible-grouping language.** Tier assignments are tied to evidence from this particular lesson and can be revised during it on the basis of the formative check. The language goes in a compact callout box in the lesson header.

**Per-level misconception notes.** For each level, the plan gives common science misconceptions, a conferring move for the teacher and a signal for small group. These appear as an inline callout within each tiered activity block, limited to 2 sentences per level.

**Sensemaking conflict prompt.** This prompt explicitly surfaces the tension between a student's prior conception and what was observed. It is embedded in the Investigation or the CER task.